**The five-phase move to Claude Desktop on 3P**

The migration from Claude Enterprise to Claude Desktop on 3P, the desktop app on a third-party cloud provider, runs in five phases:

1. Plan for migration.
2. Set up the new environment.
3. Prepare existing users.
4. Run a pilot, then move in waves.
5. Wind down Claude Enterprise.

Anthropic recommends moving one set of users at a time, with an overlap period in which both products run. The organization sets a clear cutoff date, hands each user a short checklist to finish before moving, and keeps claude.ai available until the last wave has imported.